**Why a secret can still reach a Claude Code subprocess**

Suppose a secret sits in a variable whose name gives no hint of a credential and whose value doesn't look like one either. Claude Code passes that variable on to Bash commands, hooks, and stdio MCP servers even when credential removal is on, because detection relies on variable names and value shapes. Narrow permission rules are therefore needed as a further layer. The credential removal with this limit is the subprocess environment scrub, switched on by `CLAUDE_CODE_SUBPROCESS_ENV_SCRUB=1`.